**Q: I heard Claude's monthly recap has reflection questions and can follow up on a goal. I'm on the Free plan, so do I get both?**

You can get the questions, but not the goal check-in. "A moment to reflect" offers three questions in the recap on iOS and Android, and selecting one opens a new chat with that question. "Goals" is limited to Pro, Max, and Ultra plans. On those plans you type a goal, and Claude sets up a scheduled check-in on it with you. The monthly recap as a whole, which shows how you have been using Claude, is available on Free, Pro, Max, and Ultra plans when memory is turned on, and not on Team or Enterprise plans.